Ten minutes into a recovery, the developer behind a museum's exhibit-catalog agents discovers that she has the backup file but not the key that opens it. A short inventory would have caught that. Restoring a self-hosted Claude Managed Agents backup requires these items:

* The encrypted backup, `cma_server-<old-version>.dump.age`, and its backup key, `cma-backup.agekey`. Both were created when the database was backed up.
* The `age` encryption tool, version 1.4.0 or later, which decrypts the backup.
* The old release's archive and settings, with idle cleanup turned off.
* Disk space for two databases, since the current database stays until you delete it.
* On Kubernetes, a database administrator login for creating, renaming, and deleting databases.

In the restore commands, the two file names are placeholders that she replaces with real paths. The museum deploys on Kubernetes, so she needs all five items before starting again.